`external_key_in_workspace_policy` is an error code that the Claude API's Delete External Key endpoint returns with HTTP status 400. It means that the External Key can't be deleted or reconfigured while the organization's Workspace Policy lists it as an allowed key. The code appears in the response body as the value of `error.details.error_code`.